A researcher new to Claude Code has a snippet of JSON that should run a command automatically whenever Claude needs her attention. She looks through her project and can't tell which file it belongs in, and there is no Claude folder at all.

Such automatic commands are hooks, and the hooks reference of the claude-automation-recommender skill, from the claude-code-setup plugin in anthropics/claude-plugins-official, gives their location. Hook configurations go in `.claude/settings.json`:

```
.claude/
└── settings.json  ← Hook configurations here
```

The skill also tells Claude to recommend creating the `.claude/` directory if it doesn't exist. It remains a recommendation because the skill is read-only: it analyzes a codebase but doesn't modify files. She therefore creates the `.claude/` directory, adds `settings.json` inside it, and places her configuration under the top-level `"hooks"` key.